Two teams upgrade their Claude Managed Agents SDK from a version where all built-in tools shared one config type. The Python team passes plain dicts holding `name`, `enabled` and `permission_policy`, and has nothing to change; the same holds for TypeScript and for Ruby hashes. The Java team does have work, as would a team on Go, C# or PHP: every `configs` entry for `agent_toolset_20260401` now has to be built from the type belonging to its tool, for example `BetaManagedAgentsBashToolConfigParams` for `bash`.